Dawit's team agreed to turn their returns subagent into instructions the main agent loads on demand. He has the old subagent's prompt, but he wants help writing the new skill and checking its quality.

Anthropic's single-agent-loop skill, found in the single-agent-loop-kit repository, hands this work to `/skill-creator`, which it says writes and audits skills. The skill identifies `/skill-creator` as a plugin and gives the install command:

```
/plugin install skill-creator@claude-plugins-official
```

Once it is installed, `/skill-creator` covers both of Dawit's needs: drafting the skill and auditing it. If the plugin is not available in his session, the single-agent-loop skill tells Claude to say so and do that part by hand from the step file. The kit also ships `templates/skill-template.md` for the fold step.